Writing new trust language, amending existing trust wording, and drafting or changing a beneficiary form or any other estate document all fall outside what an advisor's estate brief provides. Claude is instructed never to do any of them while running the estate-and-tax-brief skill, which Anthropic includes in its Claude for Financial Advisors plugin for surfacing unfunded trusts, titling mismatches and beneficiary gaps as prioritized flags.